**The Dragonboat Plugin for Claude: Scope and Audience**

Dragonboat appears in the Claude marketplace as a plugin, listed at claude.com/marketplace/plugins/dragonboat. Its stated purpose is to run agentic PDLC (the product development lifecycle) with Dragonboat's live operating context. That context stretches from strategy, insights and investments through products, portfolio and roadmaps to delivery and outcomes.

The plugin is meant for product, engineering and go-to-market teams. Through it, those teams work with live data and insight drawn from two places: Dragonboat itself, and the tools that have been synced into Dragonboat.

At the strategy end, the listing groups its capabilities under "strategy and steering." Teams can create goals and OKRs (objectives and key results), get updates on how progress is going, and analyze and adjust investments. At the far end sit outcomes, where the listing says teams can automate outcome tracking and spot opportunities as well as strategic or investment risks.

Between those two ends comes planning. The listing describes roadmap planning in which scenarios and ripple effects are shown before a team commits, so the consequences of a plan are visible while it is still being drawn up.

Delivery follows planning. According to the listing, the plugin lets coding agents build with context, tracks progress and closes the loop on documentation. It also automates three kinds of launch material: release notes, enablement and launch plans.